The 1-hour limit, which stops a self-hosted Claude Managed Agents sandbox on Kubernetes or Docker Compose after about an hour, calls for two precautions. In a long turn, have the agent upload or push its work as it goes. Also avoid commands that cause harm if they run twice, since a tool call interrupted by the limit can run again from the start in the new sandbox.